**Signeasy plugin: account and workspace tools**

Signeasy is a contract-tracking plugin for Claude, and its Claude marketplace listing includes three tools for accounts and workspaces:

```
signeasy_get_account_info
signeasy_get_account_summary
signeasy_list_workspaces
```

Two of the names concern the account, one for account information and one for an account summary. The third is named for listing workspaces. They sit alongside the plugin's tools for signature requests, contracts, documents and templates.